Zero data retention gained its own value in the Workspace settings of the Anthropic TypeScript SDK on 2026-12-18. A developer looking for that value after upgrading to version 1.23.0, the release that introduced it, will find it as `none`, on the Workspace field named `safeguards_storage`.